Wanting a "real" run of her ski-resort staffing planner, a developer writes `DOC_TEST_MODE=false` in her environment file. The agent, adapted from Claude Platform's Python orchestration mode example for fanning work out to parallel subagents, still stops after one turn.

The setup code explains the symptom:

```python
DOC_TEST_MODE = bool(os.environ.get("DOC_TEST_MODE"))
MAX_TOTAL_SUBTASKS = 2 if DOC_TEST_MODE else 200
MAX_SUBAGENT_TURNS = 1 if DOC_TEST_MODE else 15
MAX_MAIN_TURNS = 1 if DOC_TEST_MODE else 30
```

Python's `bool()` treats any non-empty string as true, including `"false"`. With the check triggered, the main loop and the subagent loops get a single turn each and the subtask cap drops to 2, so the full orchestration never happens.

The variable serves one purpose: it lets the automated docs harness confirm that the file compiles and completes quickly. Anyone running the example themselves should leave it unset, so she deletes the line to restore the limits of 200, 15 and 30.